**`always_ask` with no approval handler (TypeScript Agent SDK)**

`always_ask`, the `McpServerToolPolicy` value that requires approval for Claude's calls to an in-process MCP tool, depends on something being available to answer. If the application omits both `canUseTool` and `permissionPromptToolName`, or sets `permissionPrompts` to `'none'`, a call that still needs approval is denied. The one exception is a `PermissionRequest` hook that allows it. The policy list requires Agent SDK v0.3.301 or later and Claude Code v2.1.301 or later.